**Q: Do I need separate loops for the lead and the helpers in the Claude Cookbook latency multi-agent recipe? I've written plenty of tool-use loops and want to know what's different here.**

One coroutine, `run_agent`, runs any agent, whether lead or helper. In the Python recipe "Multi-agent teams under latency pressure and budgets", it is an ordinary Messages API tool-use loop with two additions. First, the shared team clock, a line such as `[elapsed 252s]`, is stamped onto the newest user message before every API call:

```python
if show_clock:
    line = stamp_elapsed(messages, clock)  # <- addition 1: the clock, before every call
```

Second, when a helper finishes, its final text is posted to the lead's inbox. One more behavior matters for your handlers: the tool calls that an agent makes in a single turn run concurrently.